**One answer built from a paragraph and a figure**

Consider a request asking whether the revenue chart in an attached report agrees with the summary written above it. Answering means reading the prose and looking at the picture. Active Claude models, `claude-opus-5-6` among them, can draw on textual and visual content together when they respond, and they bring the document into the answer where it is relevant. The capability behind this is PDF support in the Claude Messages API, which delivers a PDF through a `document` content block.